A drone-survey firm's flight-report MCP server still tells clients that its login service lives at an internal host. The developer has already moved that service's `issuer` to a tunnel hostname and needs the MCP server to agree.

This is the second document in split metadata, the MCP tunnel method in Claude Enterprise that publishes tunnel hostnames for Claude. In the MCP server's `/.well-known/oauth-protected-resource`, `authorization_servers` points at the authorization server's route. With routes named `docs` for the MCP server and `auth` for the authorization server, the excerpt reads:

```json
{
  "resource": "https://docs.abc123.tunnel.anthropic.com/mcp",
  "authorization_servers": ["https://auth.abc123.tunnel.anthropic.com"]
}
```

The entry is the new `issuer` exactly, so a path such as `/realms/example` is included if the issuer has one. Every client that reads this document now gets tunnel hostnames, and clients on the firm's own network, such as Claude Code on a member's computer, can't sign in.